A backend engineer named Tunde is building an AI agent with the Atomic Agents framework and has four jobs on his list. He must define the shape of the data, decide how the parts fit together, get his code checked, and write the tools that his agent will use. He wonders whether each job needs a separate helper from a separate place.

One plugin in the Claude marketplace addresses all four. According to its listing, the Atomic Agents plugin includes specialized agents, meaning agents that concentrate on particular kinds of work, for schema design, architecture planning, code review, and tool development. Tunde's data shapes fall under schema design, and the arrangement of parts falls under architecture planning. Checking his code is code review, and writing tools is tool development. He can install the plugin from claude.com/marketplace/plugins/atomic-agents.